# Worked example: reading a plugin marketplace's sync fields

An administrator at a Claude Enterprise organization (the Plugins API is unavailable to Claude Platform, or Claude Console, organizations and to those with HIPAA readiness enabled) calls `GET /v1/organizations/plugin_marketplaces` on the Claude API and finds this object in `data`:

```json
{
  "id": "marketplace_01HxQ3v9KpZ2mTn8RwLc4Ys7",
  "created_at": "2026-03-14T09:26:53.589793Z",
  "default_installation_preference": "auto_install",
  "last_sync_ended_at": "2026-03-20T11:02:10.000000Z",
  "last_sync_read_sha": "9fceb02d0ae598e95dc970b74767f19372d61af8",
  "name": "engineering-tools",
  "owner": { "type": "organization" },
  "source": "github",
  "sync_status": "failed_content",
  "type": "plugin_marketplace"
}
```

The identity fields come first. In a `BetaPluginMarketplace`, `type` is always `plugin_marketplace`, `id` starts with `marketplace_`, and `created_at` is an RFC 3339 timestamp. The `owner` here is the organization; for a personal marketplace it is the member. The `name` stays the same for the marketplace's whole lifetime.

`sync_status` reports the outcome of the latest synchronization. Here it is `failed_content`; the other named values are `success`, `in_progress`, `failed_transient`, `failed_auth` and `failed_limits`.

`last_sync_read_sha` holds the commit read by the last attempt that reached the repository. Commit `9fceb02` was read, but the field does not say that its content was accepted, which is what `sync_status` shows. Had the attempt ended `failed_auth` or `failed_transient`, the commit would have kept its earlier value.

`last_sync_ended_at` (RFC 3339) records when the most recent attempt to finish did so, successful or not.

Before any synchronization of this repository marketplace, `sync_status` and `last_sync_read_sha` would be null and `last_sync_ended_at` would give the creation time. The commit stays null until an attempt first reads the repository. A `manual` marketplace, whose Plugins are uploaded, has null in all three fields.